**`${CLAUDE_PLUGIN_ROOT}` does not expand: troubleshooting**

`${CLAUDE_PLUGIN_ROOT}` is an environment variable, available in Claude Code plugin commands, that resolves to the absolute path of the plugin directory. When it fails to expand, the plugin-features reference of the command-development skill in Anthropic's plugin-dev plugin (GitHub repository anthropics/claude-plugins-official) lists three checks. Ensure that the command is loaded from a plugin, check that bash execution is allowed, and verify that the syntax is exact:

```
${CLAUDE_PLUGIN_ROOT}
```